**I join Bundle targets to channels on `slack_channel_id`. Anything wrong with that for a Claude Tag access audit?**

That join catches only one of two routes. In the Claude Tag API (beta, Claude Enterprise organizations only), a Bundle is a named set of access and its targets are its attachments. A `slack_channel` target names a channel by its `slch_` ID in `slack_channel_id`. A `slack_workspace` target names a workspace by its `slws_` ID in `slack_workspace_id`, and it covers that workspace's channels as well. Add a second match: for every workspace target, find the workspace and count its channels as reached by the Bundle. Without it, you'd miss channels that get the Bundle through their workspace.